The Keycloak user of a test agent is created like the user of any other agent in a self-hosted Claude Managed Agents deployment: add a user with no group, assign roles on the **Role mapping** tab, and link it to the agent on the **Identity provider links** tab. The difference is that it receives the role of every scope. Anyone able to start that agent's sessions therefore has every scope, so delete the user after any testing.